**New description is pasted into SKILL.md. Done?**

Not quite. Once the optimized text is in the `description` field of your Agent Skill's `SKILL.md`, check two things: that it stays under the 1024-character limit, and that the skill triggers the way you expect.

The quick version of the second check is manual. With the skill installed, type a few prompts into your agent and watch what happens. The skill triggered if the agent loaded its `SKILL.md`, and it didn't if the agent went ahead without consulting it. Most agent clients show this through execution logs, tool call histories or verbose output.

Treat this as a sanity check only. A stricter test is to run 5-10 newly written queries through your trigger eval script.